An office manager named Grace wants every person in a busy Slack channel to learn that the building closes early on Friday. She asks Claude to write the notice and ping the whole channel, and no channel-wide alert goes out.

This is fixed behavior in Claude Tag, the product that lets people tag Claude in from Slack. Claude never pings @channel, @here, or @everyone, so rewording the request won't change the outcome. Claude can still draft the notice for Grace. It can also alert a Slack user group, such as an on-call rotation, if she asks it to notify that group: Claude mentions the group and Slack notifies the members, provided the workspace's Claude app has the Slack permission that group mentions need. A ping to the entire channel won't come from Claude.